**Do I need to flatten my Claude request into a plain string to count its tokens? It has a system prompt, tool definitions and a PDF.**

No flattening is needed. The Claude API's token counting endpoint, `messages/count_tokens`, takes the same structured list of inputs you would use to create a message. System prompts, tools, images and PDFs are all supported. A few inputs that the Messages API accepts are exceptions: images and PDFs have to be base64-encoded, and the MCP connector and server tools other than the advisor tool are rejected.

The response reports the total number of input tokens in one field, `input_tokens`:

```json
{ "input_tokens": 14 }
```